Anthropic has no control over which tools plugin developers offer, and it cannot confirm that the tools will behave as intended or stay the same. For that reason, users are told to rely only on plugins made by developers they trust. This caution appears on the Claude marketplace page for Ample Computer, a website and app hosting plugin.